**Anthropic's skills repository**

Anthropic's skills repository, at github.com/anthropics/skills, holds working skills for Claude that you can read and copy. When you base a custom skill on one of them, take its structure and leave its contents. Keep the folder layout and the frontmatter, then replace the instructions with your own. Examples there include `brand-guidelines`, `internal-comms`, `pdf` and `skill-creator`.